AstraZeneca said on Anthropic's Claude for Life Science Teams page that AI is a defining force reshaping how it operates across R&D end-to-end. Through R&D powered by AI, the company said, it can derive deeper biological insights, including novel approaches for patient selection. On Claude specifically, AstraZeneca stated: "Claude's commitment to mechanistic interpretability provides a safe, secure, and steerable model to empower our science-first approach."